When Claude adds a notebook to the Claude Cookbooks registry, the date it is told to record is the current day's date, written as year, month and day in the pattern YYYY-MM-DD. The example entry shows that value as a quoted string:

```yaml
  date: 'YYYY-MM-DD'
```

This rule for the `date` field of `registry.yaml` is part of the `add-registry` slash command in the anthropics/claude-cookbooks repository.